**What state does a Claude Managed Agents event loop need to keep between events? I was hoping for a stateless `switch` in C#.**

For custom tools, the ones your client executes itself, plan on two collections:

```csharp
Dictionary<string, BetaManagedAgentsAgentCustomToolUseEvent> approved = [];
HashSet<string> closed = [];
```

`approved` maps a call ID to a call that you allowed but haven't run. It waits there until the server echoes your confirmation as processed, and storing the whole event keeps `Name` and `Input` available for that moment. `closed` records the IDs of calls that already have a result. It matters because in the Managed Agents beta the server's result can show up before the call itself, and a call with a result must not be run. When a result event arrives, drop its ID from `approved` and add it to `closed`.